The `breakdown-to-next-report` skill in Anthropic's Claude for Manufacturing plugin requires two lines in its output about how the diagnosis record was joined to the MES (manufacturing execution system) downtime row. The first is "Matched the diagnosis record to MES row <asset, started_at> on asset plus start time" and the second is "counted once." The skill's reason is that flagging the possible double count without stating the rule leaves the reader to reconcile it.